# Questions about data and replies after importing claude.ai history

These answers cover Claude Desktop on third-party (3P), which sends requests to an organization's own inference provider and can import a one-time copy of claude.ai history once an administrator enables import.

**Will my teammates' chats show up if we share a workspace?**
No. The export behind the import is limited to your conversations, your projects, and your memory. Nothing from other workspace members is included, so a colleague's history won't appear in your app.

**Is there any export that contains uploaded files?**
One kind does. An organization-level export includes the contents of project knowledge files and conversation attachments, and requesting it is reserved for a workspace owner. The export that you make as a member never has those contents.

**Can imported memory overwrite the notes I've built up in Claude Desktop?**
It can't. Bringing claude.ai memory over leaves your existing notes in place.

**My export has memory, so why did none arrive?**
One possible cause is policy: where your administrator has turned memory off, the import brings no memory. Memory is also optional. In Claude Desktop 20.10192.0 or later it depends on the **Bring Claude’s memory too** checkbox in the wizard's **Review** step.

**Are imported conversations read-only?**
They aren't. Pick one in the sidebar and carry on chatting. Claude Desktop may ask you to confirm when you send the first message.

**Who answers when I continue one?**
The inference provider configured for your app generates the reply. claude.ai isn't the one responding, even though the conversation began there.